**I saw something about Claude's Code Review getting "levels". What changed, and who gets it?**

Anthropic announced in the Claude changelog that Code Review now has three review levels: Quick, Standard and Deep. A review level sets how thorough Code Review is, and Owners are the people who can choose it. The entry, titled "Code Review now has three review levels", lists the change for the Team and Enterprise account types and files it under the Engineering department. The levels differ in depth, speed and cost. Quick is the lighter pass, Standard balances the three factors and is the default, and Deep is the most thorough.